To apply fixes and improvements, Claude Cowork updates itself to its most recent version, and it tells you about this at startup. The text displayed during the update is "Setting up Claude's workspace." Anyone on a Pro, Max, Ultra, Team, or Enterprise plan who opens Cowork to hand Claude a task and meets those words is looking at expected behavior.